**Decision guide: will this client work with an environment variable credential?**

In Claude Managed Agents (beta), a vault holds credentials for an end user, and an `environment_variable` credential lets a CLI, SDK or direct API call authenticate while the agent holds only an opaque placeholder. The swap to the real secret happens at egress, outside the sandbox. This type is not yet available with self-hosted sandboxes. How the client treats the secret decides whether it fits.

**The client sends the value verbatim in a header.** This works, provided `header` is enabled in `injection_location`, the setting that picks which request parts are substituted. Prefer leaving `body` off: most services read keys from headers, and bodies, often built from the agent's working content, are the broader exposure surface.

**The client sends the value verbatim in the body.** This works once `body` is enabled. A credential created through the Claude Console is header-only unless body injection is turned on in the form. Otherwise the service sees the placeholder and rejects it until the credential is updated with `{"injection_location": {"body": true}}`.

**The client validates the key's format on startup.** It inspects the placeholder and might reject it.

**The client signs requests with the secret.** A scheme such as AWS SigV4 computes its signature from the placeholder, so the signature is invalid.

**The client trades the secret for a session token.** Substitution covers outbound traffic only. With an OAuth client-credentials grant, for example, the token in the response reaches the sandbox unredacted. Run the exchange yourself and put the resulting token in the vault.